For a developer starting a new Zoom Apps project and choosing an SDK version, the recommendation is `^0.16.26` of the `@zoom/appssdk` package. The advice applies specifically to new projects and is made by the zoom-apps-sdk skill, the Zoom plugin's reference for building web apps that run inside Zoom meetings, webinars, the main client or Zoom Phone. The plugin is partner-built and published in the anthropics/knowledge-work-plugins repository.